**Exception messages reach the agent**

Whatever an exception says inside a custom tool becomes text that the agent reads. If a tool named `lookup_order` raises an error reading "order not found", the Python reference client for Claude Managed Agents with async tools reports "lookup_order failed: order not found", built from `f"{call.name} failed: {error}"`, with `is_error` True. A successful run sends the tool's text with `is_error` False, and an empty return value is replaced by "(no output)". Every custom tool call that the client starts gets one of these answers, delivered in a `user.custom_tool_result` event.